**Troubleshooting entry: a project tag report returns `400`**

*Applies to:* the Usage and Cost Analytics API on Claude Platform, for requests that group or filter by project or project tag (beta, header `analytics-usage-cost-2026-08-24`).

*First step:* If you call the API through an SDK or the `ant` CLI, confirm that you are on the latest version before looking further.

*Symptom:* The request fails with a `400` error. Match your request to one of these causes.

**No access to project tags.** An organization without access to project tags gets this error. The support article "Track spend by cost code with project tags" explains who has access.

**Unknown tag key.** Grouping by a tag key that the organization hasn't created fails. Open the tags page in claude.ai at https://claude.ai/admin-settings/tags and compare your tag key with the tag's name.

**A grouping limit was broken.** Limits apply to grouping by project or project tag. Read the error message, because it states the limit, and adjust the request until it fits.

**Too many filter values.** The ceiling is 20 tag values in total in one request's filters. A request with 21 values is over it. Send fewer values in each request.

**A parent organization's key with project tags.** A request made with a parent organization's key can't group or filter by project tag. Make the request with each child organization's Analytics API key.

**A parent organization's key with projects.** Grouping or filtering by project fails when one of the organizations that the request reads lacks access to project tags. List the other organizations in `organization_ids`. The other rules for parent organizations still apply.